Developers acting as supervisors instead of hands-on coders is the new kind of workflow described on the page for the webinar "Mastering Async Agents: Production Insights from Cognition Labs". In that description, the shift is enabled by agents that carry out complex tasks independently and that are deployed using Claude. The company credited with deploying them is Cognition, which makes the AI Software Engineer called Devin.